**Zero Trust for AI agents: the core argument**

Anthropic's guide "Zero Trust for AI Agents" ends with a part titled "From principles to practice", which restates the case in compact form. The premise is that AI agents face unique threats, different from those of traditional IT. The guide's answer is that Zero Trust provides the framework to address those threats.

In the guide's summary, Zero Trust for agents comes down to three actions. An organization verifies every action an agent takes. It grants the agent only the minimum permissions necessary. And it contains the damage when a compromise occurs. The third action is worded with "when" rather than "if".

Alongside those three actions, the guide names six security capabilities and assigns each one a job. Identity enables attribution and access control. Observability reveals what happened. Behavioral monitoring detects anomalies. Input and output controls prevent attacks at boundaries. Integrity protections enable recovery. Defensive operations move at the speed of the threat.

These jobs do not duplicate one another. Observability, for example, shows what happened, while recovery is the role of integrity protections, and stopping attacks at a boundary belongs to input and output controls. The guide therefore treats the capabilities as a set to be adopted whole, and it puts the warning in one sentence: "Skip one capability and attackers exploit the gap."